**One of my analysts burned through what her Standard seat includes on our Claude Enterprise plan. Is she stuck, or is there a way for her to keep going?**

There is a way. On seat-based Claude Enterprise plans, the legacy plans with Standard and Premium seats, each seat's flat monthly fee comes with a usage allowance. Usage credits are available on these plans so that team members can continue working after they reach their seat's included limits. The Claude Help Center article "Manage usage credits for Team and seat-based Enterprise plans" explains how the credits work and how they are billed on your plan.